Meeting events reach a Zoom Meeting SDK for Linux bot through callbacks that are registered before the join request is made. The Zoom plugin's example supplies three of them, `onMeetingJoined`, `onMeetingEnds` and `onInMeeting`, to a `MeetingServiceEventListener`. Ahead of that, it includes `meeting_service_interface.h` and calls `CreateMeetingService` and `CreateSettingService`. The final call in its `JoinMeeting()` function is `Join` on the `IMeetingService`:

```cpp
m_pMeetingService->SetEvent(
    new MeetingServiceEventListener(&onMeetingJoined, &onMeetingEnds, &onInMeeting)
);
m_pMeetingService->Join(joinParam);
```